A startup founder has finished her pitch in a chat with Claude, and now three people want it in different ways. One investor asked for a PDF, an advisor works in PowerPoint, and her cofounder just wants to see it. She would also like to adjust a few details by hand.

Presentations made with Beautiful.ai MCP, the Claude marketplace connector that builds and edits Beautiful.ai decks, have a route for each request. A deck can be exported to PDF or to PowerPoint, which covers the investor and the advisor. It can be shared, which covers the cofounder. It can also be opened in the editor, where the founder can carry on with it outside the chat. The connector's tool list includes `export_presentation`, `create_public_link` and `create_password_protected_link`.